**Q: MDM-managed fleet, plus some devices on a bootstrap server. Where do I block nested sessions for Claude Desktop on 3P?**

Edit whichever of the two supplies each device's configuration. Devices configured through MDM need the names in the MDM profile, and devices configured by a bootstrap server need them in the server's response. In both cases the key is `disabledBuiltinTools`, and the names to add are:

```
mcp__ccd_session__start_session
mcp__ccd_session__hand_off_to_session
```

With both names in place, Claude can't start nested sessions, which are the separate sessions that it starts for a task in Code, the embedded Claude Code interface in Claude Desktop on third-party (3P). The block holds even when a user asks for a nested session, and from inside one.